**Handover memo: ownership of our Claude project**

To Priya, who takes over the Google Cloud project that runs Claude Models on Google Cloud (Anthropic managed).

**Your role.** You now have `roles/claude.admin` (Claude Admin) on the project. No other predefined role opens the Claude Console or carries the permissions checked on our Anthropic organization. Keep in mind that organization-level routes reach the entire organization, not a single workspace.

**Roles you'll hand out.** Two narrower roles sit below yours, and both are granted on the project too. `roles/claude.viewer` (Claude Viewer) has all `get` and `list` permissions on workspace resources and can't change anything. `roles/claude.user` (Claude User) adds the ability to create and change those resources. Your role includes everything that both allow.

**Grants to leave alone.** The project has a service agent that neither of us created by hand; it came from enabling `claude.googleapis.com`. Taking away its role grants would stop the product from working in this project.

**Your first visit to the Claude Console.** Google may put a consent screen in front of you. Choose the account that you use in the Google Cloud console, and if a checkbox labeled **See, create, edit, and delete your Anthropic-managed Claude Platform resources** is shown, select it and click **Continue**. Left unselected, it keeps the Claude Console from connecting, and you'll be asked to try again.

**What isn't in your hands.** To Google, the Claude Console is a third-party app. Our Google Workspace or Cloud Identity administrator controls the app access settings, and anyone Google blocks stays out of the Claude Console until that administrator allows the app.